The mid-level poller and `EnvironmentWorker.run()` are the two things that claim work items for a self-hosted Claude Managed Agents environment, where your own worker executes the tools. `EnvironmentWorker.handle_item()` is not a third option. It only services an item that has been claimed already, and it does not poll. The Anthropic SDK's `EnvironmentWorker` class also has no `run_one()` method, so code should not call one.